At a stock-photo agency, a shell script fires for each tagging job and starts a TypeScript program, but the program never exits, so processes pile up. It calls the method intended for an always-on service.

`EnvironmentWorker`, the SDK helper for self-hosted sandboxes in Claude Managed Agents (beta on the Claude API and Claude Platform on AWS), has two methods. `run()` (Go: `Run()`) continues indefinitely, picking up sessions as they arrive. `handleItem()` (Python: `handle_item()`; Go: `HandleItem()`) handles one work item already claimed by `ant beta:worker poll --on-work` or your own poller, and returns when the worker finishes with that session.

The agency needs `handleItem()`. It accepts `workId`, `sessionId`, `environmentId`, and `workSecret` (Python: `work_id`, `session_id`, `environment_id`, `work_secret`; Go: `WorkID`, `SessionID`, `EnvironmentID`, `WorkSecret`). Any omitted value comes from the matching `ANTHROPIC_*` variable. The CLI poller doesn't set `ANTHROPIC_WORK_SECRET`; you set it.